**Q: How does a KMS key policy need to account for the workspace on Claude Platform on AWS?**

For customer-managed encryption keys (CMEK) on Claude Platform on AWS, attaching fails when the key policy leaves out the workspace. The fix depends on the style of your policy.

If the policy lists workspaces, add this workspace to each list. Such a policy can't list a workspace that doesn't exist yet, so selecting the key while creating a workspace fails. Create the workspace without the key, then add it to the key policy.

If the policy doesn't list workspaces, check that the `aws:SourceArn` condition matches this workspace's ARN. Don't remove that condition.